**Q: I was browsing the Anthropic SDK for Java repository and spotted a module called `anthropic-java-detekt-rules`. What is it there for?**

That module holds custom rules for detekt, one of the two tools that `./scripts/lint` runs in anthropics/anthropic-sdk-java (the other is ktfmt). The rules cover the Java SDK's house style, which the module's README describes as the "Kotlin source, Java callers" interop conventions. According to that README, built-in detekt rules can't express those conventions, so the repository carries its own. Each rule is a Kotlin class under `src/main/kotlin/com/anthropic/detekt/`, registered in `AnthropicRuleSetProvider.kt` and enabled under the `anthropic:` key in `config/detekt/detekt.yml`.